A hospital administrator wants to get better at using AI herself, and she is also leading a change in how her department works. She needs to know where Anthropic's lessons are, what to take first, and how to see her progress.

Claude Academy is meant for both of her roles. Anthropic's post of August 20, 2026 describes it as serving individuals who use AI day to day and leaders driving organizational transformation, with tools for learning to apply AI effectively and safely. There are two ways in: go directly to academy.claude.com, or open the "Learn more" tab in the Claude profile menu. Claude Academy recommends courses based on a learner's areas of interest and completed learning, which helps her choose a starting point. It also tracks course completion and badges, so she can see what she has finished.